**Book holds that go missing on long answers**

A public-library assistant recommends titles and places holds through the app's own functions. On short replies the holds go through, but on replies that needed several requests some are never placed. The handler scans only the final response for calls.

With Resumable Messages, in beta on the Claude API under the `resumption-2026-10-08` header, one turn can span several responses, and client tool calls (functions the app executes) may appear in any of them. When `stop_reason` is finally `tool_use`, the calls to run are those from every response of the turn, apart from skipped calls. The last response might hold no `tool_use` block at all.

The fix is to collect complete `tool_use` blocks as each response arrives, run none of them during pauses, and execute the collected set, minus skipped calls, once the turn stops with `tool_use`.